**Listing user profiles with AWS credentials**

A caller holding an AWS access key, secret key and session token can list user profiles by signing the request with SigV4, using the string `aws:amz:$AWS_REGION:aws-external-anthropic`. The region also appears in the hostname, and `ANTHROPIC_AWS_WORKSPACE_ID` supplies the workspace header. This is the form that the List User Profiles call takes on Claude Platform on AWS.

```bash
curl https://aws-external-anthropic.$AWS_REGION.api.aws/v1/user_profiles \
    -H 'anthropic-version: 2026-10-21' \
    --aws-sigv4 "aws:amz:$AWS_REGION:aws-external-anthropic" \
    --user "$AWS_ACCESS_KEY_ID:$AWS_SECRET_ACCESS_KEY" \
    -H "x-amz-security-token: $AWS_SESSION_TOKEN" \
    -H "anthropic-workspace-id: $ANTHROPIC_AWS_WORKSPACE_ID"
```